Three kinds of added host can need adding again when an MCP tunnel in Claude Enterprise switches certificate options: one moved from the old install, one removed to keep pods and hosts at three or fewer, and one removed so that the old install could go early. The last two return only if the replacement install has passed its tool call test. All three are added from the replacement, which is their new first host.